Provision Templates is a tag of five operations in the Zoom Phone API, as inventoried by the Zoom plugin in Anthropic's knowledge-work-plugins repository. On `/phone/provision_templates`, GET lists provision templates (`listAccountProvisionTemplate`) and POST adds one (`addProvisionTemplate`). On `/phone/provision_templates/{templateId}`, GET fetches a single template (`GetProvisionTemplate`), PATCH updates it (`updateProvisionTemplate`) and DELETE deletes it (`deleteProvisionTemplate`). Of the five operation IDs, only `GetProvisionTemplate` begins with a capital letter.